**Q: When I take a calling plan off a Zoom Room through the Zoom Phone API, the path ends in `{type}`, yes? And what's the call for assigning plans?**

That's right, the removal path ends in `{type}`. The Zoom plugin's rest-api reference (anthropics/knowledge-work-plugins) lists this pair of Zoom Phone API operations:

```
POST   /phone/rooms/{roomId}/calling_plans
DELETE /phone/rooms/{roomId}/calling_plans/{type}
```

The POST, operation ID `assignCallingPlanToRoom`, assigns calling plans to the Zoom Room identified by `{roomId}`. The DELETE, `unassignCallingPlanFromRoom`, removes a calling plan from that room. The matching user endpoint names its parameter differently: `DELETE /phone/users/{userId}/calling_plans/{planType}` uses `{planType}`, while the room endpoint uses `{type}`.